Before a client visit, an account executive looks over a short company briefing and sees two lists: talking points for the meeting and the company's business relationships. He asks a colleague why the two are indented differently. The briefing came from the tear-sheet skill in S&P Global's plugin in the anthropics/financial-services repository, which builds lists with one function, `createBulletList`, in two styles.

The skill assigns the `"synthesis"` style to earnings highlights, strategic fit, integration considerations and conversation starters. Relationship entries get the `"informational"` style. In the function's code, a synthesis list has a deeper left indent with a hanging indent for the bullet, while an informational list has a smaller left indent and no hanging indent.

```javascript
createBulletList(items, "synthesis");     // indent { left: 360, hanging: 180 }
createBulletList(items, "informational"); // indent { left: 180 }
```